A bank's export pipeline is designed to wait until a desktop Cowork conversation is marked finished before copying it. The queue never drains, because the field the developer checks is absent from every record.

Conversations run on users' machines come from the Compliance API's local session endpoints (Claude Enterprise only), and these objects include `updated_at` but no `status`. The server keeps no lifecycle status for them. What Anthropic captures is the series of Claude API calls, also called inference calls, that the client makes during the session. Retention is applied to each of those calls individually, and retention determines whether a session is visible.

The pipeline should therefore stop waiting for a completion flag. It can find recently active sessions by calling `GET /v1/compliance/apps/sessions/local` with the `updated_at.gte` filter and fetch their transcripts again as they gain messages. It should also expect a session's early calls to expire before its later ones.